# Build log: a document summarizer on a local MCP server

**Setup.** The documents live behind a stdio Model Context Protocol (MCP) server, so I run the MCP client myself and use the Anthropic Python SDK's client-side MCP helpers (`pip install "anthropic[mcp]"`, Python 3.10 or later).

**Entry 1.** All work happens inside two nested blocks, `stdio_client` and `ClientSession`, after `initialize()`. The first call puts a resource in a user message as a content block. The second hands the server's tools to the SDK's tool runner and waits for the final message.

```python
from anthropic import AsyncAnthropic
from anthropic.lib.tools.mcp import async_mcp_tool, mcp_resource_to_content
from mcp import ClientSession
from mcp.client.stdio import StdioServerParameters, stdio_client

client = AsyncAnthropic()


async def main() -> None:
    async with stdio_client(StdioServerParameters(command="mcp-server")) as (read, write):
        async with ClientSession(read, write) as mcp_client:
            await mcp_client.initialize()

            resource = await mcp_client.read_resource(uri="file:///path/to/doc.txt")
            response = await client.beta.messages.create(
                model="claude-opus-5-6",
                max_tokens=1024,
                messages=[{
                    "role": "user",
                    "content": [
                        mcp_resource_to_content(resource),
                        {"type": "text", "text": "Summarize this document"},
                    ],
                }],
            )
            print(response)

            tools_result = await mcp_client.list_tools()
            runner = client.beta.messages.tool_runner(
                model="claude-opus-5-6",
                max_tokens=1024,
                messages=[{"role": "user", "content": "What tools do you have available?"}],
                tools=[async_mcp_tool(tool, mcp_client) for tool in tools_result.tools],
            )
            final_message = await runner.until_done()
            print(final_message)
```

**Entry 2.** One resource made the conversion raise `UnsupportedMCPValueError`, which signals an MCP value that the Claude API doesn't support. The candidates are an unsupported content type, an unsupported MIME type, or a resource link. Resource links have a specific remedy: resolve them with the MCP client first, then convert.

**Entry 3.** A teammate will port this to Go, where the equivalent is `UnsupportedValueError` and arrives as a returned error instead of being thrown. A Java or C# port would catch `AnthropicInvalidDataException`.